**Q: To get the second batch of Glean search results, I just send a page number or an offset, don't I?**

No. As the enterprise-search skill's API reference in anthropics/claude-tag-plugins describes it, Glean's `/rest/api/v1/search` endpoint paginates with `cursor`, an opaque token. You leave `cursor` out of the request for page 1. The response then includes a `cursor`, and you pass that value back verbatim in the request for the next page:

```json
{"query": "vacation policy", "pageSize": 5, "cursor": "...",
 "requestOptions": {"facetBucketSize": 10}}
```

Two signals tell you when to stop. The response's boolean `hasMoreResults` says whether another page exists, and the `cursor` field is absent from the response on the last page.